A small engineering firm has a script that pastes the full text of a document into one prompt and asks Claude about it. The script handled short inspection reports well. Then a project manager fed it the complete specification set for a bridge, and the text was too long to send.

The cause is that prompts to Claude have hard token limits, so a very long document simply won't fit when it is included whole. The approach that gets around this is Retrieval Augmented Generation (RAG). The firm's developer splits the specifications into smaller pieces, called chunks, in a preprocessing step and adds a search mechanism. For each question, the application finds the most relevant chunks and puts only those into the prompt, which lets it scale beyond what a single prompt can hold.